Add Federation Rule Workspace, the Claude API endpoint that enables a workload identity federation rule for a workspace, takes two identifiers. The path parameter `federation_rule_id` is a string holding the ID of the federation rule. The body parameter `workspace_id` is a string holding the tagged ID of the workspace for which the rule is enabled. The `anthropic-version` header is optional on this endpoint.

```
POST /v1/organizations/federation_rules/{federation_rule_id}/workspaces

{"workspace_id": "wrkspc_01AbCdEfGhJkLmNpQrStUvWx"}
```